**Using Claude Code with Google Cloud or Microsoft Foundry**

To run Claude Code against Microsoft Foundry, set the environment variable `CLAUDE_CODE_USE_FOUNDRY`. Google Cloud offers two routes, and each has its own variable. The Anthropic managed route, called Claude Models on Google Cloud (Anthropic managed), is chosen with `CLAUDE_CODE_USE_ANTHROPIC_GOOGLE_CLOUD`. The other route is Google Cloud's Agent Platform, which Claude Code uses when `CLAUDE_CODE_USE_VERTEX` is set. Match the variable to the offering you intend to use, since the two Google names select different ones.